A backend engineer at a furniture retailer is writing the service that issues tokens for a live support feature, where an agent views a shopper's web page. She holds two similar-looking Zoom credentials and must decide which one belongs in the token.

For the Zoom Cobrowse SDK, the answer is the SDK Key. The `zoom-cobrowse-sdk` skill, part of the partner-built Zoom plugin in anthropics/knowledge-work-plugins, separates the two credentials by purpose. The SDK Key appears in the CDN URL that loads the SDK, and it is the value of the `app_key` claim in the JWT, the signed token her server returns:

```
app_key: "SDK_KEY"
```

The API Key serves only optional REST API calls and is not used in the JWT at all. The skill names putting the API Key into `app_key` as a common mistake, so she leaves the API Key out of the token.